# Annotated commit message: removing three hand-set beta headers

The commit below comes from a service that uses the Claude Files API, the Claude Skills API and the memory stores of Claude Managed Agents (beta) through the Anthropic SDK. Beta headers are the `anthropic-beta` values that enable beta features.

```
Remove manually set beta headers

- drop skills-2025-10-02 from Skills API calls
- drop files-api-2025-04-14 from Files API calls
- drop managed-agents-2026-04-01 from client.beta.memory_stores.* calls
```

**First line.** The Skills API has left beta, and its requests work with no beta header of any kind. Nothing replaces the removed value.

**Second line.** The Files API has left beta too. These two removals were not prompted by failures, since requests that send `skills-2025-10-02` or `files-api-2025-04-14` continue to succeed. What the old values do is keep responses in the old beta shapes. Removing them ends that, so the code that reads those responses should be retested in the same change. One Files API call still needs a header, though a different one: a `files.list` filtered by `scope_id` requires `managed-agents-2026-04-01`.

**Third line.** This removal fixes a real bug. The SDK already places `agent-memory-2026-07-22` on every `client.beta.memory_stores.*` call. Adding `managed-agents-2026-04-01` by hand left both values on the request, and memory store requests with both return a 400.

| Removed value | Effect while it was still sent |
|---|---|
| `skills-2025-10-02` | Success, old beta response shape |
| `files-api-2025-04-14` | Success, old beta response shape |
| `managed-agents-2026-04-01` on memory store calls | 400 error |